**We already moved a design system to Claude. If our Owner runs "Move everything" again, it'll refresh that copy, won't it? Or we could delete the artifact first to force it?**

Neither approach works. A later move from standalone Claude Design doesn't update a design system that has already moved to Claude. Moving many projects at once, "Move everything" included, skips that design system, and keeps skipping it even after its artifact is deleted. Deleting also removes the artifact's link, version history, comments, and any changes or sharing made in Claude, and in some cases the design system can't be moved again. Contact support before deleting if you're unsure.